A financial journalist is writing about whether AI tools at banks handle real volume or only small trials, and he wants a hard number from live use. Anthropic's December 18, 2026 article on Morgan Stanley supplies one. Morgan Stanley built an agent with Anthropic, using Claude Sonnet 4.6, to help its controllers investigate records that don't match when the books close each month. Finance staff call these differences breaks. In the first month the agent was used, it processed 18,000 breaks across multiple systems to investigate and identify their causes. To report it accurately, he should say that 18,000 counts breaks processed and covers that first month of use.